**Can the system prompt outlive the conversation in the cache?**

Yes. A Claude API request may keep its system prefix cached for an hour through an explicit `cache_control` marker with `ttl: "1h"`, while the top-level `cache_control` field (automatic caching, where supported) holds the conversation tail for the default 5 minutes. The system prefix renders before `messages`, so the long-lived entry leads and the short-lived one follows. Swapping the two lifetimes is not allowed. What permits one direction and forbids the other is the TTL ordering rule: longer TTLs must come first.